Spiral by Every enforces writing quality, its core value, with outcomes, the Claude Managed Agents feature that grades an agent's output against a rubric. Each draft from Spiral's writing agent is scored against a rubric of Every's editorial principles and the user's voice, and both of these are pulled from memory. Only drafts that clear the bar are returned.